**How to ask Claude for a speaker tracker built from Gmail**

These steps produce a spreadsheet of conference speaker details from confirmation emails.

1. **Turn on Gmail access.** Open the connectors directory and enable the Gmail integration. Then confirm that Gmail is toggled on in the chat bar. This access lets Claude search your recent emails, extract event details and organize the logistics.

2. **List the information to pull.** Name each item you want from the replies. For a conference, that could be the speaker's name and company, the session topic they confirmed, a time preference if mentioned, A/V (audio and video) needs, travel arrangements if they came up, and whether a bio and headshot have arrived.

3. **Say what to create.** Tell Claude that the output is a tracker, and name the spreadsheet elements you need. You can request working formulas, color-coded cells, clear sections, frozen headers and sortable columns. You can also describe the typography and color style.

   ```
   Search my Gmail for speaker confirmations and extract their name and
   company, session topic, time preference, A/V needs, travel arrangements,
   and whether they've sent their bio and headshot. Build me a tracker with
   working formulas, color-coded cells, clear sections, frozen headers and
   sortable columns. The typography and color should look editorial and refined.
   ```

4. **Open the real file.** What appears in the chat is a preview, and it shows only the basic structure. Download the spreadsheet and open it to see the formulas, color-coding and formatting. You continue editing in that file.